**Two different customers hit a 403 on Claude's `/v1/chat/completions`, and I can't find the detailed code. How do I tell which linked billing problem each has?**

You can't read it from a code, because that endpoint doesn't send linked billing (beta) error codes such as `user_profile_billing_not_authorized`. In its error form, `error.type` is `invalid_request_error`, and `error.code` carries the error type, for example `billing_error`.

Match on the HTTP status plus `error.code`. The `403` errors look alike there, and so do the two `402` errors, so treat every linked billing error that fits as a candidate and follow the checks for each. A `401` for an access token is different: it uses the `/v1/messages` error form on both endpoints.